**The round-0 diagnostic in a Claude cost-reduction search**

An eval-driven cost-reduction search looks for the cheapest configuration of a Claude-powered app that keeps quality equal or better. It treats model tier and effort as one grid, with tiers as rows and effort notches as columns, and explores that grid with a staircase walk that steps down a tier on a pass and right to higher effort on a fail. Before any grid cell is paid for, the search runs a round-0 diagnostic that characterizes the workload with three signals: output-token share, turns per task, and effort sensitivity.

Two of the three need no new runs. The search has already repeated the baseline configuration several times to establish the noise bar, which is the run-to-run variation of the eval, and the transcripts of those repeats reveal both output-token share and turns per task. Effort sensitivity has to be bought, at the price of one or two cheap cells run on the old model at a different effort.

The signals sort workloads into two profiles. A workload that is output-heavy, multi-turn and sensitive to effort tends to find its winner near the low-effort cells of the top rows, so repeats should be budgeted there. A workload that is input-heavy, single-shot and flat across effort belongs to the exception class, in which per-token price dominates the bill. For that class the walk is expected to descend through the tiers quickly, and the repeat budget belongs to the bottom rows.

The diagnostic's authority has a firm limit. It allocates repeats, and it never changes the cell at which the walk enters the grid.